# Questions and answers: ambiguous items in k12-check-for-understanding

These answers describe the verification rules of `k12-check-for-understanding`, a skill in Anthropic's `anthropics/k12-teacher-skills` repository that builds short math checks. The stem is the question text and the key is the intended answer.

**What most often gives an item a second defensible answer?**
The skill names four recurring causes: factor order; equivalent forms; a right verdict reached by invalid reasoning; and rounding, units or unstated precision.

**Can `b × a` be marked wrong when the key is `a × b`?**
Only if the stem says which factor names the group count. The two products are the same number, and their order is a convention.

**What does a repaired stem look like?**
"Which expression matches the picture?" allows the reversed order. Rewriting it as "Which expression shows the number of groups times the size of each group?" names the property and rules the reversal out, so the wrong choice can stay.

**May `0.5` be a wrong choice when the key is `1/2`?**
No. The skill counts `1/2`, `0.5`, `2/4` and `50%` as a single answer, so listing any two of them creates two correct options.

**Are choices such as "No, because…" allowed to share a verdict?**
Several whole-statement choices can carry the correct verdict and differ only in justification. The format holds up only when the stem asks to be judged on the reasoning.

**Is a rounded value automatically wrong?**
It is not. Against a key correct to the tenth, a choice correct to the nearest whole unit remains defensible until the stem fixes the precision.